**`/remote-control <message>` and `/remote-control off`**

`/remote-control` changed how it treats text after the command in Claude Code 2.1.347 (December 14, 2026). With a message, it turns Remote Control on and sends that message to Claude. With `off`, it turns Remote Control off. Naming the session is the job of `/rename`.

```
/remote-control <message>
/remote-control off
/rename
```